A property-management firm's maintenance agent was built with a coordinator that hands work to helpers, and the developer wanted to know where a landlord's instruction such as "go ahead and book the plumber" has to appear before the server treats it as the landlord's wish.

In a Claude Managed Agents (beta) multiagent session, the `auto` tool permission lets the server decide on a tool call. For that decision, your intent is only what your client sends on the primary thread, which is the coordinator's thread. Two things qualify: the text of `user.message` events and the description in a `user.define_outcome` event. The landlord's instruction belongs in one of those.

This does not wall the decision off from everything else. The server can still read other text in the session, and that text can sway an `auto` decision, including toward allowing a call.